An operations lead at a hotel group, Farah, wants to see every sending identity her organization has set up for guest messages and whether each one is ready on its channels.

Sent, a service for messaging over SMS, WhatsApp and RCS, calls these identities Sender Profiles. According to its Claude marketplace listing, the Sent connector can create, list, view, update and delete an organization's Sender Profiles and check channel readiness for each one. The listing's tool list includes `sender_profiles.list` and `sender_profiles.get`. One step happens outside the conversation: required documents are submitted in the Sent dashboard. Farah can ask Claude to list the profiles and report each one's channel readiness, then go to the dashboard for any required documents.